Claude Code features native OAuth support for remote MCP servers, the vendor-maintained servers that expose a service's tools and resources. Anthropic said in its June 18, 2025 announcement that this ensures secure connections to a user's existing accounts. The user authenticates to their servers once, and Claude Code handles the rest. There are no API keys to manage and no credentials to store.